# How much weight can a Claude benchmark number bear?

Anthropic's cost measurements for Claude models come from experiments of different sizes. The number of runs and the way problems were chosen decide how far a figure can be trusted.

**Run counts.** The upgrade ladder, which compares successive model versions on a 478-problem subset of the SWE-bench Pro coding benchmark, ran every model at its shipped defaults. Claude Fable 5 has three runs behind it. Claude Opus 5, Claude Opus 5.5, Claude Sonnet 5 and Claude Sonnet 5.5 have two each. Every other model has one. Scores on this subset are not comparable to the public leaderboard.

One consequence shows in the step from Claude Opus 4.7 to Claude Opus 4.8. Priced as a customer is billed, the newer model solved the same share of tasks for 14% less per solved task, and that result rests on a single run of each model.

DeepWideSearch was repeated more. Its 220 questions cover 15 domains and combine many-row collection with multi-hop retrieval, and each configuration ran 3 times. Claude Fable 5 needed 7.9 minutes per problem at default effort and 4.5 minutes at the `low` effort setting.

**Selection.** Many runs do not remove a selection effect. On BrowseComp, a browsing-agent benchmark, Anthropic picked 10 problems that Claude Fable 5 reliably solved alone. A delegated setup, in which a Claude Fable 5 orchestrator hands work to one Claude Sonnet 5 worker, averaged $6.45 USD per run against $11.99 USD for Claude Fable 5 alone. The 90th-percentile costs were $12 and $33 USD. Those ratios are about a half and about a third. The delegated figures carry a measurement band of about 20%, and they come from the very runs used to pick the problems.